A Claude Tag pairing code links a Slack workspace to a Claude organization on a Team or Enterprise plan. It works once and expires 15 minutes after it's issued. A Slack workspace admin generates it with `@Claude connect`, and the Claude Owner redeems it, so when those are different people they should plan to be online together. The Owner should also send the Slack admin the request to install the Claude app early, since app approval can take time.